**Why a path wildcard can cross a slash in srt**

Because one URL segment can hold an encoded slash (`%2F`), the Anthropic Sandbox Runtime (srt) lets a `*` in a path match `/` in its ask and deny lists for network requests. Those lists also accept `*` anywhere in the host, as in `*-upload.example.com`. Every request-rule entry, whether in `network.allowRead`, `allowWrite` or `denyWrite`, pairs an `allowedDomains`-style host with an optional path glob. Matching ignores the query and letter case and works on the decoded path. An entry reaches everything beneath it, with one exception: globs in an allow list or in `unless` must match exactly.